A gym chain's agent freezes memberships in a desktop admin program, and its progress dashboard shows the final result of each turn as a picture. Now and then the dashboard goes blank, because the final result was just the text `OK`.

The code assumed a guarantee that doesn't exist. With the computer use tool (`computer_toolset_20260801`) on a supported model such as `claude-opus-5-6`, Claude can return several actions in one response, called a batch action. Claude typically finishes a batch with `screenshot`, so that it can observe the outcome before determining its next step. Some batches end on another action, such as `left_click` or `type`.

A developer who wants a screenshot at the end of every batch can say so in the system prompt, by instructing Claude to end each group of actions with a screenshot.